**Q: Which Zoom Linux SDK examples deal with raw audio and video? I need to receive streams now and might send my own later.**

A: Four of the examples listed in the Linux Meeting SDK guide of the Zoom plugin for Claude cover raw media:

- **GetRawVideoAndAudioExample** subscribes to raw audio/video streams.
- **GetRawVideoAndAudioAPIExample** shows API-based raw data access.
- **SendRawVideoAndAudioExample** sends custom video/audio as a virtual camera or microphone.
- **SendRawVideoAndAudioWithRTMSExample** shows raw data with RTMS integration.

For receiving streams with the Zoom Meeting SDK for Linux, GetRawVideoAndAudioExample matches what you describe. When you get to sending your own media into a meeting, SendRawVideoAndAudioExample is the one that acts as a virtual camera and mic.